Picking an observability partner for Claude API usage and cost can start from the capability a team wants without coding it. Advanced querying and visualization through OpenTelemetry points to Honeycomb. Automatic tracing and monitoring under LLM Observability is what Datadog supplies. An agentless setup with dashboards and alerts that work out of the box describes the Grafana Cloud integration.